**An admin wants to delete the IAM roles today**

An administrator who plans to stop using an Amazon S3 bucket might be tempted to begin by deleting the IAM roles that let Anthropic reach it. In Enterprise Frontier Safeguards (EFS), a beta feature, that action belongs at the end. Every workspace has to release the bucket in the Claude Console first. The bucket then sits in the **Draining** status, during which both the bucket and the roles stay in place. Revoking access completes the retirement of the customer-owned bucket.